**registry-browser (Legal Builder Hub skill)**

`registry-browser` is a skill in the Legal Builder Hub plugin (`legal-builder-hub`), which lives in Anthropic's GitHub repository anthropics/claude-for-legal. It searches the registries the user watches, meaning GitHub repos or marketplace-style indexes that hold community legal skills. It shows each match with its description and offers to display the full `SKILL.md`, the file that defines a skill, before anything is installed. The command takes an optional search query as its argument:

```
/legal-builder-hub:registry-browser [search query]
```